August 31, 2026 is a dividing line for Claude on two cloud platforms. An account or project whose first use of Claude on Bedrock or Vertex fell on that day or later is subject to the 400 for edited history ahead of replayed thinking. One with an earlier first use has an uncertain outcome, except on Claude Mythos 5.1, Claude Mythos 5.2, Claude Fable 5.2, Claude Sonnet 5.6 and Claude Opus 5.6. The rule covers preserved-thinking requests that leave `prefix_mismatch_behavior` unset.